Tomasz is building a guitar practice planner as an MCP App, and Claude won't tick off exercises on screen when asked. He opens Chrome's console hoping to see what the planner and Claude say to each other, finds none of that traffic, and begins adding his own print statements.

He doesn't need them to see the exchange. The MCP Apps SDK (`@modelcontextprotocol/ext-apps`) already logs the protocol messages between Claude and a view, which is one rendered instance of the app's UI. It logs them with `console.debug`, so in Chrome they appear at the **Verbose** level.

To troubleshoot his app tools, the tools that a view registers so that Claude can change what it shows, Tomasz opens developer tools and turns on the **Verbose** level. Some SDK errors show up there too, in lines that start with `Sending message`.